**`add_slide.py` and `clean.py` in the `pptx` skill**

`scripts/add_slide.py` and `scripts/clean.py` are two helpers in the `pptx` skill of Anthropic's anthropics/skills repository that operate on an unpacked deck directory. The first duplicates a slide, or a `slideLayoutN.xml`, and does all the package bookkeeping; it also takes a `.pptx` directly with `-o out.pptx`. The second deletes slides, media and rels (relationship entries) that are no longer referenced. Run `clean.py` only after the `<p:sldIdLst>` element is final.

```
scripts/add_slide.py unpacked/ slide2.xml [--after slideN.xml]
scripts/clean.py unpacked/
```